Not every controller under `IMeetingService` in the Zoom Windows Meeting SDK is available on all platforms. The singleton hierarchy guide in the partner-built Zoom plugin (Anthropic's knowledge-work-plugins repository) sets apart a Windows-only group. Among its members are `IMeetingPollingController`, `IMeetingWhiteboardController`, `IMeetingDocsController`, `IEmojiReactionController`, `IClosedCaptionController`, `IMeetingSignInterpretationController`, `IMeetingPhoneHelper`, `IMeetingH323Helper`, `IMeetingRemoteController`, `IMeetingRemoteSupportController`, `IMeetingUIController`, `IMeetingIndicatorController`, `IMeetingAANController`, `IMeetingProductionStudioController` and `IZoomRealNameAuthMeetingHelper`. The condition that guards this group is:

```
#if defined(WIN32)
```